Marisol maintains the website for a small bakery. She asked Claude Code to rewrite a long menu page, then opened the step-by-step review of its changes and found only a short excerpt ending in a count of leftover lines.

That excerpt is how Replay Theater, a Claude Code mod in the anthropics/claude-code-playground repository, draws each step. A step displays at most 12 diff lines, and anything beyond that is summarized as "… N more lines". Unchanged lines appear only beside a change, with one line of context, and a skipped run of unchanged lines is marked "⋯".

The mod's authors chose these limits because a Write tool call can replace a whole file. When Marisol sees "⋯", it stands for lines that stayed the same, while "… N more lines" tells her the diff went past the 12-line cap.